**Keep the attribution block in its own `system` entry**

Claude Code's attribution block, the short system prompt prefix holding client name, version and a conversation fingerprint, needs to stay in its own entry of the `system` array when a gateway forwards the request. The gateway shouldn't convert `system` into a single string. `api.anthropic.com` regards a merged block that begins with the attribution header as attribution from start to finish, and it drops everything merged in, including the rest of the system prompt.